**Context editing (beta): when to use it**

Context editing, which is in beta, clears old tool results out of an AI agent's requests to Claude. It is the feature to use when an agent runs long tasks full of tool results that Claude no longer needs. Reading log files one at a time is a typical case: Claude reads a log, decides whether it explains some failed payments, and moves on. Each new request resends every log already read, so without context editing the request for the 20th log carries the full text of 19 logs Claude is done with.